How much of the product development process can Claude automate? That question was the subject of a talk at Code w/ Claude 2026 Tokyo, going by its published description. The same description said the speaker would share practical knowledge on overcoming unease about the flood of information in the age of AI and applying it to the product at hand. The speaker was Yuta Hayashi, and the session was "How to integrate Claude into your daily life."